A QA engineer was fuzzing a product in which customers type their own names for the tool servers they connect. When she entered `__proto__` as a name, the agent session would not accept the server, and she filed it as a bug.

The refusal was intended. The product is built on the TypeScript Claude Agent SDK, and version 0.3.299 changed three requests, `initialize`, `mcp_set_servers` and `claim_session`, to refuse a set of reserved MCP server names:

- `__proto__`
- `__defineGetter__`
- `__defineSetter__`
- `__lookupGetter__`
- `__lookupSetter__`

An MCP server that uses one of these five names needs a different name before any of those requests will take it. For a product with user-chosen names, the practical fix is to check the form input against this list and ask for another name before the value reaches the SDK.